Hi all! I can message my Claude Managed Agents session from Go just fine, but I've been hunting for a separate "confirm" method for tool approvals. What's it called?

**Answer:** You're already calling it. `client.Beta.Sessions.Events.Send` carries user messages and tool confirmations alike. Its `Events` parameter is a slice of `anthropic.BetaManagedAgentsEventParamsUnion`, and the field you set on the union picks the kind of event: `OfUserMessage` for a message, `OfUserToolConfirmation` for your allow or deny on a paused tool call. A small helper therefore serves both uses:

```go
send := func(e anthropic.BetaManagedAgentsEventParamsUnion) error {
    _, err := client.Beta.Sessions.Events.Send(ctx, session.ID, anthropic.BetaSessionEventSendParams{
        Events: []anthropic.BetaManagedAgentsEventParamsUnion{e},
    })
    return err
}
```

Build the union with the appropriate `Of...` field, pass it to `send`, and check the returned error.